Who writes the self-hosted worker, and which credential does it hold? For Claude Managed Agents (beta), there is a platform where you are the author and Google Cloud credentials replace the environment key. Your worker there returns the output of every custom tool call by sending a `user.custom_tool_result` event, and like any self-written worker it should act on each call's permission outcome. That platform is Claude Models on Google Cloud (Anthropic managed).